**Briefing: Shopify's early access to Claude Opus 4.6**

**Context.** Shopify tested Claude Opus 4.6 before its public release, and two Shopify Staff Engineers described the results in an Anthropic article dated February 9, 2026. The company's engineers began by feeding the model into iterative planning loops they had already built around Claude.

**An underspecified request.** Paulo Arruda asked Claude Opus 4.6 to move something from one page into another menu item and gave no details. He said the model made the move and also created many details he hadn't known he wanted until he saw them. "It anticipated my next ask and just did it," he said.

**A language port.** Ben Lafferty, who works on Shopify's Assistants team, had Claude Opus 4.6 port a large library from TypeScript to Ruby for an internal prototype. By his account, the model built a shim to run against the test cases already in the repo. It then ported almost the entire spec in one shot while validating against the original test set.

**Lafferty's overall judgment.** He called the instruction following of Claude Opus 4.6 "significantly improved." He also said it was the first Anthropic model that felt like a true collaborator in his day-to-day work, and that the time horizon of tasks he can hand off to the model continues to grow.

**Shopify's role in the process.** Arruda said that early testers are "partners in development" rather than passive testers, and that Anthropic listens and iterates when they identify issues or patterns.